The review team at a language-tutoring startup batches its work on Fridays. A developer plans to store only the IDs of the conversations that Anthropic flagged and to fetch the text when a reviewer opens the ticket, assuming that it stays available while the matter is unresolved.

That plan can lose the text. In the Safety Cases API (beta, part of the Compliance API), a Safety Case is an item from Anthropic that lists flagged messages, and those messages expire. A read reports the expiry time in `content_expires_at`, at most 28 days after the message's own `created_at`. For example, a message created on `2026-11-23T17:58:12.482913Z` shows `2026-12-21T17:58:12.482913Z`.

An open Safety Case does not push that time back, and a message can become unreadable even earlier. The job should therefore read and save every flagged message as soon as its Safety Case arrives.